**The 1-minute wait after adding an MCP tunnel CA**

The wait before deployment is the last step of adding a certificate authority (CA) to a Claude Enterprise MCP tunnel that uses your own certificates. It lasts 1 minute and comes after an Owner has added `ca.crt` and the fingerprints have been compared. The pause exists because a new CA can take time to apply. Once it's over, continue with your task, such as deploying a server certificate from that CA.